**Reusing containers on your own runners**

To cut startup time, an infrastructure engineer named Leila plans to keep a few long-lived containers and let every Claude session from her company's Slack run on whichever one is free.

For Claude Tag in a self-hosted environment, where sessions run on the organization's own runners, this design carries a risk. Shared containers leave behind session transcripts and Claude Tag memory, including memory from private channels and group DMs. A later session on the same container or disk can read those leftovers and can also change them.

To prevent this, Anthropic strongly recommends one fresh container or VM per session. Leila should drop the shared pool and have each session start in a new container or VM. Since the risk extends to a shared disk, she should avoid reusing one disk across sessions as well.